While reviewing a pull request for a conference-organizing tool, a developer notices that the slide-making entry in the agent's configuration states no revision, while the team's own speaker-briefing entry does. She wonders whether only home-made entries can be pinned.

Both kinds can. In Claude Managed Agents, each item in the agent's `skills` array references a skill, a reusable resource of expertise. Its `version` field accepts `"latest"` or a specific version number. The field is optional on pre-built Anthropic skills and on custom skills alike, and it defaults to `"latest"` when omitted. In this TypeScript call (beta `managed-agents-2026-04-01`), both entries resolve to the latest version:

```ts
const agent = await client.beta.agents.create({
  name: "Conference Agent",
  model: "claude-opus-5-6",
  system: "You prepare speaker materials.",
  skills: [
    { type: "anthropic", skill_id: "pptx", version: "latest" },
    { type: "custom", skill_id: "skill_abc123" },
  ],
});
```

To pin either entry, set its `version` to a specific version number.